Marco studies plant root development, and the suggestions he gets from AI read like a textbook introduction: correct, broad and useless for his specific mutants. When he does explain his setup, the next session starts from zero.

The Claude Academy course AI Fluency for Scientists (beta) names the cause: AIs tend to answer generically unless they have context about the person's work. Its section "Give AI the context and goals it needs" shows what an AI has to know to be helpful and how to make that context carry over from one session to the next. After it, Marco would have an AI that already knows his research, his methods and his goals, along with five experiments to try with it.